**Q: Subprocessors sound like a privacy topic. Why does a SaaS contract review skill give them their own category?**

The saas-msa-review skill, from the commercial-legal plugin in Anthropic's claude-for-legal repository, agrees that subprocessors are a data protection issue. It calls the issue SaaS-specific because the subprocessor list changes over the life of the subscription. Claude is told to check three elements against the team's position in `~/.claude/plugins/config/claude-for-legal/commercial-legal/CLAUDE.md`. One is the current list: published, available on request, or unavailable. Another is change notification: an advance notice period, or none. The last is objection rights, which range across blocking, notice-and-terminate, notice-only, and none.